**`Stop`, `SubagentStop`, `TaskCompleted` and `TeammateIdle` with `onFailure`**

`Stop`, `SubagentStop`, `TaskCompleted` and `TeammateIdle` are Claude Agent SDK hook events that ignore `onFailure: "block"`. That matcher option, written `on_failure="block"` in Python, normally blocks the action when a hook callback fails. On these four events the action goes ahead even if the callback fails. The option itself requires TypeScript Agent SDK v0.3.317 or later, or Python Agent SDK v0.2.177 or later.